`port`, `autoPort`, and `url` are the fields of a `.claude/launch.json` configuration entry that deal with how a Claude Desktop Code tab preview reaches your server. `port` is a number giving the port the server listens on, 3000 by default. `autoPort` is a boolean for how port conflicts are handled. `url` is a string with the address the preview opens instead of `http://localhost:<port>`.

```json
{ "name": "my-app", "runtimeExecutable": "npm", "runtimeArgs": ["run", "dev"], "port": 8443, "url": "https://localhost:8443" }
```